The default assumption for writing an Agent Skill is that Claude is already very smart, so a Skill should carry only context that Claude does not have. Authors put the assumption to work by challenging every piece of information in the Skill with three questions. They are "Does Claude really need this explanation?", "Can I assume Claude has this information?" and "Does this paragraph justify its token cost?" Together they test need, prior knowledge and the price paid in the context window.